Marcus, a junior mobile developer, returned to his pull request and found things he hadn't done. A small 👀 had appeared on a teammate's comment, an earlier thread from Claude was marked resolved, and a new check was listed.

All three came from Code Review, the feature on Team and Enterprise plans in which Claude reviews GitHub pull requests. On the pull request, a review does a short list of things:

- It posts comments, with findings inline on the affected lines.
- It posts a check run named **Claude Code Review**.
- It resolves its own earlier comment threads.
- It can react with 👀 to a comment command, such as `@claude review`.

The 👀 was the reaction to his teammate's request for a review, and the resolved thread was one that Code Review had opened itself. His branch was untouched, because a review doesn't push commits.